A security lead may want the prompts that engineers and analysts send to Claude covered by the same safeguards that customers get. For a business that already offers the Enterprise Frontier Safeguards (EFS) beta to its customers, the answer is a distinct organization for staff, called the internal organization. The EFS terms that apply there are the same ones. Businesses that don't serve Claude to customers use the regular Claude Platform setup for EFS instead.